**Attaching your own AWS KMS key to an Anthropic workspace**

Using a key identified by an AWS KMS ARN as a workspace's customer-managed encryption key (CMEK) takes three Claude Admin API steps in order: register, validate, attach. This sequence applies outside Claude Platform on AWS, which uses a different client and omits validation. The Python SDK (releases since August 26, 2026) handles the first two under `external_keys` and the last with a workspace update:

```python
# 1. register
key = client.beta.organization.external_keys.create(
    display_name="prod-key",
    geo="us",
    provider_config={"type": "aws", "kms_arn": "arn:aws:kms:..."},
)
# 2. validate
client.beta.organization.external_keys.validate(key.id)
# 3. attach
client.beta.organization.workspaces.update("wrkspc_...", external_key_id=key.id)
```